The earnings-analysis skill in Anthropic's anthropics/financial-services repository requires each earnings update to end with a "Sources" section that lists all materials with URLs. Its verification checklist adds further conditions. Beat/miss analysis, which compares results with estimates, cites where the consensus came from and gives a date. Guidance changes cite both current and prior guidance. Key statistics have footnotes, all URLs are clickable hyperlinks rather than plain text, and all SEC filings link to the EDGAR viewer.